Periodic checks on a long Claude Fable 5 build can be requested with a short addition to the prompt. It asks the model to devise a way of checking its work, repeat it on a schedule you choose, and let subagents compare the work with the specification. Separate subagents with fresh context tend to do this better than self-critique. Replace both bracketed placeholders with your interval in this self-verification instruction:

```text
Establish a method for checking your own work at an interval of [X] as you build. Run this every [X interval], verifying your work with subagents against the specification.
```